# Specification for a request linter for async tools

This linter inspects a Claude Messages API request before it's sent. Rules A to C apply when the request uses async tools, meaning it has the wait tool, a running result (`status: "running"`), or a late result (one that follows an earlier result of the same call).

**Rule A: main model.** Flag a model without async tool support. Error prevented: `does not support async tools`.

**Rule B: fallback models.** Flag each unsupported model in `fallbacks`, and suggest removing it or replacing it with a supported one. If every entry is removed, suggest leaving the `fallbacks` field out. Error prevented: `uses async tools, which that model does not support`.

**Rule C: advisor model.** Flag an unsupported `model` on the advisor tool. Error prevented: `cannot be used as an advisor in a request that uses async tools`.

**Rule D: definitions.** Scan the whole history, not just the newest message. Every running result needs its custom tool defined in the request, whether or not the call has ended. Suggest restoring the definition, never deleting only a late result. Error prevented: `only when the call's tool is a custom tool that the request defines`, whose path can identify an old running result.

**Rule E: compaction.** Flag the `compaction` parameter (compaction on demand) if any running or late result exists, ended calls included. Suggest compaction at a token threshold, a `context_management` edit, only when `messages` lack a `compaction` block from compaction on demand. Error prevented: `` `compaction` cannot be used with a running or late `tool_result` ``.

**Rule F: callers.** Flag a running result for a call that Claude's code made through programmatic tool calling. For slow tools, suggest `allowed_callers` set to `["direct"]` or omitted, because direct calls can be async. Error prevented: ``a `tool_result` for a call made by a program``.